A choir director who knows a little Python wants Claude to draft program notes for the spring concert. She has never called a model from code and expects a long setup with her secret key typed into the script.

The Anthropic Python SDK for the Claude API needs one install:

```bash
pip install anthropic
```

After that come an import and a client:

```python
import anthropic

client = anthropic.Anthropic()

client.messages.create(
    model="claude-opus-5-6",
    max_tokens=1024,
    messages=[{"role": "user", "content": "Draft a program note for a spring choir concert."}],
)
```

The empty parentheses are deliberate. Called without arguments, `anthropic.Anthropic()` resolves credentials from the environment: `ANTHROPIC_API_KEY`, `ANTHROPIC_AUTH_TOKEN`, or an `ant auth login` profile. For local development this form is preferred, and the key should not be hardcoded in the file.